**I read `webhook-timestamp` on Inference hooks requests as milliseconds and only reject old ones. And `webhook-id` is just for logging, I think. Anything wrong there?**

All three points need correcting. On requests that Inference hooks (Claude Enterprise organizations only) sends to your AI security server, `webhook-timestamp` is the signing time as Unix time in seconds, written as a decimal string. Reject it when it differs from your clock by more than 5 minutes (300 seconds) in either direction, future as well as past. In Python:

```python
signed_at = int(timestamp)
if abs(time.time() - signed_at) > 300:
    return False
```

`webhook-id` does more than label logs. It uniquely identifies the delivery, equals the body's `request_id`, serves as your idempotency key, and is the first component of the signed payload.